**Can you walk me through the pipeline? What does Claude actually do inside Brian Impact Foundation's BEES platform?**

As Anthropic's customer case study describes it, BEES (Benevolence Enhancing Expert System) starts by gathering diverse types of data related to social problems and innovation from the open web. That raw data is sent to Claude, which does three things with it: it extracts potential candidate information, summarizes the contents, and analyzes the quality, structure and type of the data. A filter applies next, because only information that meets a certain quality threshold is used in the final step. Claude then organizes that information according to the criteria Brian Impact Foundation uses to assess fellowship applicants.